After a tool call, one part of the Databases on AWS plugin runs. The plugin's page in the Claude marketplace on claude.com describes this component by its timing, while other components there are described by where they run, what they connect to or which Aurora DSQL tasks they cover. The component that follows a tool call is named PostToolUse.